**A plugin refused before any download starts**

Claude Code can reject a plugin without fetching a single file. For plugins listed in a marketplace (a plugin catalog) with an `npm` source, the `package` field gets validated first, whether the plugin is being installed, updated, or loaded. A value such as `github:acme/formatter` fails that check, and Claude Code quotes the value along with a reason, here `it is not an http or https link`. The sentence to search for in such a message is `An npm plugin source must name a registry package`.